**Question:** I came across something called the Valuecase App on the Claude marketplace. What is it meant for?

**Answer:** The Valuecase App is for customer onboarding and sales work. Its Claude marketplace listing describes the purpose in one line: "Create customer onboarding portals and digital sales rooms, update action plans, and track client onboarding progress". That covers three jobs: building portals and sales rooms for customers, keeping action plans current, and following how far a client has come in onboarding. The app works through Valuecase MCP, which connects Claude to your Valuecase workspace so that these jobs can be handled from the conversation.